A data team lead is asked by her analysts what their jobs would look like if an assistant took the first pass at incoming requests. She wants an example from a real company.

Descript, an AI-powered video editing platform, is one. According to Anthropic's Claude Tag guide for startups (November 13, 2026), Claude Tag, which is Claude working in Slack, is now Descript's first line of support for data requests and initial analyses. Product, growth, RevOps and finance ask questions in Slack and get answers grounded in Descript's dbt models. The growth team, for example, asks why lifecycle subscriptions dropped.

Descript's data team does two things alongside this. It tracks the artifacts that Claude generates, to see which data assets matter most across teams. It also spends its own time on strategic questions and on building the context that makes self-serve work.